**What `is_error` is for in hand-written Claude tool loops**

Setting `is_error: true` on a `tool_result` block tells the Claude API that the tool the application ran did not succeed. A `tool_result` is the block that answers a `tool_use` request from Claude. In a loop written by hand, a raised error should not end the program. The code catches it, puts the error message in the block's `content`, sets the flag, and sends the block back. Typical triggers are a malformed date or a calendar API that refuses an event with too many attendees.

```python
{
    "type": "tool_result",
    "tool_use_id": block.id,
    "content": "Too many attendees (max 10)",
    "is_error": True,
}
```